**Q: I've got the renewal-briefing agent from Anthropic's agent-sdk-workshop running, which is fun! Now I'd like to play with how jumpy it is about risk and whether it really consults the playbook. Where do I start?**

Both are system-prompt experiments that the Account Intelligence breakout suggests.

The first is the evidence threshold, or how much support a risk needs before it is reported. Compare "Flag any risk signal" with "only flag risks with multiple confirming data points".

The second is playbook adherence. Add the line "Always check the churn-signals KB before assessing health" and see whether being explicit helps. KB stands for knowledge base, here the mock sales playbooks.

Account A-2201 (Pelledryn Data Sciences) is a useful one to rerun after each change, because its metrics are healthy while its interaction history shows the executive sponsor leaving.